**How can I tell whether caching is doing anything?**

*New to the Claude API. I turned on prompt caching with `cache_control`, and the replies look the same. Where do I see its effect? Some of my calls stream.*

Caching doesn't alter the reply, so look at the token counts. Three fields inside the response's `usage` object track cache performance: `cache_creation_input_tokens` (tokens written to a new cache entry), `cache_read_input_tokens` (tokens retrieved from the cache) and `input_tokens` (tokens after the last cache breakpoint, the point that `cache_control` marks). For streaming calls, read them from the `message_start` event.

With the Python SDK, you can print them from a non-streaming `client.messages.create` result:

```python
print(response.usage.model_dump_json())
```

If the creation and read fields are both 0, the prompt wasn't cached.